Following a tutorial from July 2025, Mei presses Ctrl+R in Claude Code to view the record of her conversation, and a search of her earlier input appears in its place. She wonders whether her terminal is misconfigured.

Nothing is broken, because the shortcut was reassigned. Claude Code 1.0.113 (September 13, 2025) moved the keybinding for toggling the transcript from Ctrl+R to Ctrl+O. A few days later, version 1.0.117 (September 19, 2025) added history search on Ctrl-R, to recall previous commands in the way bash and zsh do.

After those two releases, Mei presses Ctrl+O to toggle the transcript and Ctrl-R to find something she entered earlier. Guides written before September 13, 2025 may still list Ctrl+R for transcript mode.